**Avoiding redundant supports on a social studies task**

Two scaffolds that demand identical cognitive work from a student do not both stay on a task; the second one is removed. An extra support earns its place only by offering "a genuinely different mode" from the primary scaffold, which is always selected first. Claude is given this instruction by the social studies reference file of `k12-lesson-differentiation`, the Anthropic skill that adapts lessons for students below, at and above proficiency level.